**Deciding what happens to invisible characters in Claude Code**

Content that Claude works with in Claude Code sometimes contains characters a person can neither see nor type. Claude needs an instruction from you on how to treat them, and there are two choices: leave them in place or take them out. A reply such as "remove those characters" settles it. The message that calls for this choice contains `holds characters that you can't see or type`.